**How a model knows a kitten is like a cat**

Jamal tutors adults in digital skills. One learner asks, "If Claude only gets numbers, how can it tell that two words mean nearly the same thing?" Jamal wants an explanation that fits on a whiteboard.

The concept he needs is the embedding. Text is split into tokens, chunks with numerical IDs, and a language model assigns each token a multi-dimensional score. That score makes the token a point in space, and tokens with similar meanings land near each other even when their IDs are far apart.

He can draw two axes, cute and big, and plot animals:

```
"cat" = [ 8.0,  3.5 ]    cute, big
```

"Kitten" belongs nearby. A third axis, "dangerous", would help separate tiger from kitten. Real LLM embeddings work the same way, with thousands of unlabeled dimensions instead of two named ones.